Someone has asked for a "reopen and resubmit" button in the admin console of a stargazing-guide app. The idea is that writing fresh findings to the bucket would bring a finished investigation request from Anthropic back to life.

That button can't work. The requests are Safety Cases in Enterprise Frontier Safeguards, in beta on Claude Platform, and a close is permanent. Once the Safety Case file under `review-cases/` has `status.type` set to `closed`, it never returns to `open`, and Anthropic ignores any response file written to `review-responses/` afterward. A better console reads `status.type` first and offers the upload form only for `open` Safety Cases. Reviewers should also know that a file can be replaced only until Anthropic reads a valid one: the first valid response it reads is the one that counts, and it can't be changed.